Counsel at a company with no European business skipped the system-by-system listing during setup and wonders what else she should be ready to answer about how the firm uses AI.

The cold-start interview in the ai-governance-legal plugin, from Anthropic's claude-for-legal repository, asks a light set of questions whatever the inventory choice, in order to size the practice:

- What kind of AI touches the company: generative, classification, recommendation, automation or something else?
- Who experiences it: customers, employees, candidates or no humans?
- Does the company train or fine-tune models, or only consume third-party AI?
- Does it keep model cards, system cards or similar documentation?
- Who manages vendor AI relationships: procurement, legal or a dedicated AI team?
- Is AI used in decisions that affect employees or customers?